Jessica Zoob, Chief Executive Officer of Morgan Stanley Fund Services (MSFS), said in Anthropic's December 18, 2026 article that "AI agents have the potential to fundamentally change the economics of fund administration." In her account, every new client and layer of complexity has historically meant more manual work. With Claude, she said, MSFS can start to break that link by absorbing complexity into its workflows, so it can grow with clients and serve them better and faster.